Needing a precise number for what a computer use or browser use request to Claude consumed means looking past the rounded figures. The overheads quoted for `computer_toolset_20260801` (about 4,500 input tokens) and `browser_toolset_20260801` (about 6,600) are only approximations for default members. The exact count for a particular request appears in the `usage` object of its response. For a figure ahead of time, the token counting endpoint provides an estimate.